**Why does `compaction` give a 400 when all my async calls are already done?**

I figured I only had to wait for everything to finish before compacting my Claude Messages API conversation. Nothing is running, and the request still fails.

**Answer:** Finishing the calls doesn't lift the restriction. Compaction on demand, requested through the `compaction` parameter, is unavailable with async tools. The 400 error occurs whenever `messages` contains a running result (a `tool_result` with `status: "running"`) or a late result (a later `tool_result` for that call), whether or not the calls have ended.

What you can use is compaction at a token threshold, through the `compact_20260112` edit. Despite the similar name it is distinct from the `compaction` parameter, and it supports async tools.